Thinking is available on four Sonnet models and two Haiku models on Claude Platform. For Sonnet, the supported IDs are `claude-sonnet-5-6`, `claude-sonnet-5-5`, `claude-sonnet-5`, and `claude-sonnet-4-6`. For Haiku, they are `claude-haiku-5-5` and `claude-haiku-4-5-20251001`. The feature lets Claude reason through a problem before it gives an answer.